# Worked Example: A First Contribution to Claude Code Action

Suppose a developer wants to change Claude Code Action, the Claude Code action for GitHub pull requests and issues, and follows the contributing guide in anthropics/claude-code-action.

She forks the repository on GitHub, clones her fork, installs dependencies, sets her Anthropic API key and branches from `main`:

```bash
git clone https://github.com/your-username/claude-code-action.git
cd claude-code-action
bun install
export ANTHROPIC_API_KEY="your-api-key-here"
git checkout -b feature/your-feature-name
```

Her first attempt misbehaves, so she turns to the guide's debugging advice. It recommends `console.log` in development, the GitHub Actions logs for runtime issues, and act with the `-v` flag for verbose output:

```bash
act push -v --secret ANTHROPIC_API_KEY="$ANTHROPIC_API_KEY"
```

With the bug fixed, she commits, runs the three checks that the pull request process calls for, and pushes:

```bash
git add .
git commit -m "feat: add new feature"
bun test
bun run typecheck
bun run format:check
git push origin feature/your-feature-name
```

After creating the pull request, she considers existing users. She concludes that a workflow that works today could behave differently after upgrading, even though nothing changed on the workflow's side. That is the guide's condition for adding the `breaking-change` label. Workflows on `@v1` receive each release straight away, so the label is the only warning they get.

Two steps remain in the process: ensuring that all CI checks pass, and requesting review from maintainers.